**Stopping cleanly when the context window overflows**

Tool results, reasoning and messages accumulate in a long-running agent until the Claude API can reject a request as too large. The research agent in the Claude Cookbook's context engineering notebook (Python) survives that moment: it records `hit_limit = True`, leaves the loop, and still returns the messages, notes and token counts gathered so far. It does so by wrapping the Messages call in `try`/`except` and reading the caught error as a context window overflow or a similar input-too-large problem. The exception class is `anthropic.BadRequestError`.

```python
try:
    response = client.messages.create(**kwargs)
except anthropic.BadRequestError as e:
    # Context window exceeded (or similar input-too-large error)
    hit_limit = True
    break
```